**Which header goes with `billing_policy`?**

A Claude API request that includes `billing_policy` is using linked billing, part of Claude Platform OAuth, and has to carry a beta header. Requests that leave `billing_policy` out can go without it. The requirement belongs to a feature that is still prerelease: parameters, endpoints and behavior may shift while the beta runs, and production suitability isn't assured. The header value to send is `user-profiles-billing-2026-10-01`.